# How hook decisions and permissions combine in Claude Code

A hook is a user-defined shell command that Claude Code runs at a fixed point in its lifecycle. A `PreToolUse` hook runs before a tool executes and can answer `"allow"` or `"deny"`. For hooks defined in a settings file or in a plugin's `hooks/hooks.json`, these two answers carry unequal weight.

**Allow has a ceiling.** Such a hook can't loosen restrictions beyond what permission rules permit. A deny rule in settings still applies after the hook returns `"allow"`. Four kinds of permission prompt also survive the approval:

* reads from network paths
* MCP tools marked `requiresUserInteraction`
* calls to tools that an Agent SDK app marks `always_ask`, unless the permission mode approves the call
* connector tools that the organization set to `ask`, in sessions where that setting reaches Claude Code

Plan mode adds another limit. When a `PreToolUse` hook allows a file edit there, the edit receives the same prompt, block, or approval that it would receive with no hook. Approving the plan or switching to another permission mode lifts the limit.

**Deny holds in every mode.** `PreToolUse` hooks fire ahead of any permission-mode check, in all modes including `dontAsk`. A hook that returns `permissionDecision: "deny"` therefore blocks the tool even in `bypassPermissions` mode or under `--dangerously-skip-permissions`, and users can't escape the policy by changing modes.

One exception applies. A mod can approve a call that the hook blocked when the machine has no managed settings and no `managed-mcp.json` file and the session doesn't use `/login` credentials for a Team or Enterprise plan.